A brand director for a global consumer company is caught between two worries. Her designers cannot draw up every version of a site that changes for each visitor, and she is unwilling to let an AI do whatever it likes with the brand. Puneet Mehta, Founder and CEO of Netomi, gave this same tension as the reason Netomi built Cortex. When a brand's digital experience can reason, he said, the way its teams manage it has to change: "They can't design every variation in advance, and they also can't give frontier AI unlimited discretion over a global brand." Cortex, the Claude-powered interface in Netomi's ADX Studio, is his answer. Teams use it to state their business objectives in natural language, so the enterprise sets the direction.